Staying on top of email is the goal that one Claude marketplace listing ties to three named features: Auto Labels, Auto Drafts and Auto Archive. They cover labeling mail by whether it needs an answer, drafting responses, and clearing low-priority messages from the inbox. All three belong to Superhuman Mail, an email and calendar assistant for Gmail and Outlook offered as a plugin for Claude.